Whenever his crossword-building agent gets stuck on a corner of the grid, a hobbyist developer pastes the whole conversation into a stronger model and copies the suggestions back by hand. He wants that consultation to happen without him.

The advisor tool on Claude's Messages API does this. The executor, the faster and lower-cost model doing the work, calls on a higher-intelligence advisor model, which Anthropic runs server-side. The advisor reads the transcript and returns a plan or course correction, and the executor carries on.

Setup has two parts. He adds a tool of type `advisor_20260301`, with the advisor model, to the request's `tools`. Because the feature is in beta on the Messages API, he must also send the beta header `advisor-tool-2026-03-01`. The header is required, so the tool definition alone isn't enough.